A crossword-app developer's clue-checking agents name `claude-haiku-4-5`, while the company's Google Cloud account offers that model as `claude-haiku-4-5@20251001`. Rather than editing each agent, she maps the name once in the settings of the self-hosted Claude Managed Agents server:

```yaml
inference:
  provider: vertex
  region: us-east5
  project_id: my-project
  model_id_overrides:
    claude-haiku-4-5: claude-haiku-4-5@20251001
```

The optional `model_id_overrides` setting pairs a Claude API model ID with the provider's own name for it. It works the same way elsewhere: on Amazon Bedrock, `claude-opus-5-6: us.anthropic.claude-opus-5-6`; on Microsoft Foundry, where the value is a deployment name, `claude-opus-5-6: team-a-opus`. Both sides of an entry must name the same model, because the server builds each request for the model that the agent names.